**Logical page numbers in PDF prompts**

Logical page numbers are the numbers that a PDF viewer shows, and they are the ones to use when a prompt to the Claude API mentions a page. A related practice concerns order: put the PDF ahead of the text. In a Messages API user message, that means the `document` content block comes first and the `text` block holding the question follows it.